**Checklist: redirecting an OpenAI client to Claude**

At a bicycle retailer, a background job writes product descriptions with an official OpenAI SDK. The engineer wants to test Claude on the same job, using a service account key that is scoped to the whole organization.

The OpenAI SDK compatibility layer for the Claude API needs these edits:

1. Point the base URL to the Claude API, `https://api.anthropic.com/v1/`.
2. Swap the OpenAI key for a Developer API key from the Claude Console.
3. Change the model name to a Claude model, for example `claude-opus-5-6`.

This engineer has one more step. When the key is a personal or service account key scoped to the organization, every request must also carry the `anthropic-workspace-id` header. Setting it as a default header on the client covers all calls at once. The layer is primarily intended for testing and comparing models.